**Does my scheduled deployment follow the latest agent version?**

*I moved our reporting agent in Claude Managed Agents to a newer model last week. The weekly scheduled deployment uses that agent, so it's covered too, right?*

It isn't covered yet. Updating an agent in Claude Managed Agents (beta) creates a new agent version, and a scheduled deployment keeps using the old one, including its old model. You have to move the deployment to the new agent version yourself.

Leaving it has a lasting cost: when the old version's model is retired, the next scheduled run fails and the deployment stops starting sessions. Check the model's retirement date on the Model deprecations page and move the deployment before then.